Pricing for the Claude API's code execution tool depends on what it is used with. Used with the web search or web fetch tools, code execution is free. In other cases, each organization has 1,550 free hours per month, and the rate after those hours is $0.05 per hour. The free allowance is counted per organization and per month.